**Headers dropped from the param types in anthropic-sdk-typescript**

TypeScript code written against an SDK release from before 2023-12-21 may treat `x-api-key` or `anthropic-beta` as part of a request's param types. Anthropic's TypeScript SDK took both headers out of those types on that date and flagged the removal as a breaking change. The release responsible was version 0.12.0, so an upgrade from 0.11.0 or earlier passes through it.